**Q: We have permission rules that allow certain shell commands, and in Auto mode I'd like more of Claude's commands to go through the safety check anyway. Can Claude Desktop on 3P do that without us deleting the rules?**

It can. In Claude Desktop on 3P (third-party mode), set the boolean `classifyAllShell` inside the `autoModeRules` key (available since version 6.28899.2):

```json
{
  "classifyAllShell": true
}
```

In Auto mode, where Claude decides which actions need approval, this suspends the permission rules that allow Bash or PowerShell commands. More of Claude's commands then wait for Auto mode's check. The suspension applies in Auto mode. A model applies the `autoModeRules` rules, so they are not a boundary; `disabledBuiltinTools` is the key that blocks a tool for certain.